Some Claude Message Batches (sets of Messages API requests run asynchronously) rely on a beta feature. One example is `output-300k-2026-03-24`, which raises the `max_tokens` cap to 300,000 for batches on supported models, though not Claude Opus 5.6 or Claude Sonnet 5.6. In the Claude Java SDK, such a batch does not go through the usual `client.messages().batches()` service. It is sent through the beta client path instead:

```java
client.beta().messages().batches()
```